**Translating in-house vocabulary for other kinds of practice**

A practice profile in the litigation-legal plugin (GitHub repository anthropics/claude-for-legal) is a file that records how a lawyer works. The plugin's `cold-start-interview` skill writes it for one of three roles: `in-house`, `firm-associate` or `solo`. Some template sections carry terms that belong only to in-house practice, such as "ASC 450 reserves" and "board / audit committee memo". For a user outside the in-house role, the skill gives Claude two permitted treatments of such a section: omit it, or translate the vocabulary into the equivalent solo or firm-associate concept.

Omission shows plainly in the firm-associate profile. That profile is organized around case theory, the pivot fact on which the case turns, partner review, and the seed brief, a prior brief in the firm's house style. The reserve, board-memo and ASC 450 sections are left out, and so are the fee and retainer sections that belong to solo practice.

Translation is spelled out for solo practitioners. An in-house lawyer's "board memo" corresponds to the solo lawyer's "client update letter". The in-house "reserve methodology" has two counterparts, and the side determines which one applies. On the plaintiff side it is a "case-value read", and on the defense side it is an "exposure read". Two solo lawyers on opposite sides therefore see the same in-house concept under different names.

One limit holds whichever treatment Claude picks. The skill's instruction reads: "Do not carry the accounting-standard language into a solo profile." A solo profile may describe a case-value read or an exposure read, but it does not speak of ASC 450 reserves.